**Q: Why do Claude Managed Agents sandbox nodes need two DROP rules per address family? And won't they break the node's health probes?**

These are the rules, installed at boot on sandbox nodes whose boot you control, with `eni+` matching pod interfaces under the AWS VPC CNI:

```sh
for tables in iptables ip6tables; do
  $tables -w -t mangle -I PREROUTING 1 -i eni+ -m addrtype --dst-type LOCAL -m conntrack --ctstate NEW -j DROP
  $tables -w -I INPUT 1 -i eni+ -m conntrack --ctstate NEW -j DROP
done
```

They catch different traffic. The `PREROUTING` rule in the mangle table drops each connection a pod opens to an address its node holds, including the node ports of NodePort and LoadBalancer Services. The `INPUT` rule drops each connection that ends at the node once kube-proxy has rewritten its destination. Probes keep working, because neither rule touches the node's own probes of its pods.